A developer at a furniture retailer is building an agent that reads supplier webpages and updates catalog records. One agent holds every tool, so instructions planted on a webpage could steer the same agent that edits records.

Claude Managed Agents (beta) supports splitting reading from acting across three agents in one multiagent session:

- **Lead:** The agent the session runs. It has no built-in tools, and the `predefined_agents` list of its `subagents` names the other two agents. It gives each one a task and reads what comes back.
- **Fetcher:** Holds only `web_fetch` and `web_search`, each limited with `allowed_domains`. Its system prompt sets the format for the short results it returns.
- **Writer:** Holds the tools that write files, run commands or change records, on the `auto` or `always_ask` permission policy. It has no web tools and reads only the lead's task.